**Telling a removed event type from a changed one in MCP**

When a subscription under the Model Context Protocol (MCP) Events extension (SEP-3415, Final, created 2026-10-05) is terminated, the attached `error` reveals whether the event type vanished or was altered. Suppose the server changed the subscription arguments schema in place. The error's `data` then reads:

```json
{"feature": "inputSchema", "reason": "schema_changed"}
```

A changed payload schema puts `"payloadSchema"` in `feature` instead, and either way the error is `Unsupported`. If the server no longer offers the type at all, `data` is `{"kind": "event"}` and the error is `NotFound`.